Porting a car-wash loyalty app from hand-written HTTP calls to the Anthropic PHP SDK, a developer copies the old code's leftovers into the SDK's extra request options. These are `extraHeaders` and `extraQueryParams`, set in `RequestOptions::with()`. The leftovers include an `anthropic-beta` header and a query parameter that the SDK method call already passes by name.

Both should come out. A beta feature is enabled through the `betas` parameter of a beta method, instead of through an `anthropic-beta` header. Each query parameter belongs in exactly one place, either as a documented parameter of the method or in `extraQueryParams`, never in both.

After the cleanup, the extras hold only what the method call doesn't already set:

```php
use Anthropic\RequestOptions;

$options = RequestOptions::with(
    extraQueryParams: ['my_query_parameter' => 'value'],
    extraHeaders: ['my-header' => 'value'],
);
```